Running a model-and-parameter sweep on Sierra's `tau2-bench` calls for details that general advice does not cover, such as which tasks to run and how to wire the runner. Anthropic's Picking the Right Model workshop (Code with Claude conference, repository anthropics/cwc-workshops) keeps its generic sweep guidance in `sweep.md` and puts the harness-specific details in a companion that is read alongside it. Nothing in the companion alters the general method; it only instantiates that method for tau2-bench and the workshop's demo. That companion is `references/tau2-bench.md`, inside the eval-audit-and-sweep skill.